**Our tunnel has a single CA certificate that we need to rotate soon, and I'm nervous about traffic dropping. How do we avoid an outage with Anthropic's Terraform provider?**

The concern is valid, because a tunnel with no certificate refuses MCP traffic, and changing the certificate destroys and re-creates the `anthropic_beta_tunnel_certificate` resource. Set `create_before_destroy` on that resource:

```terraform
resource "anthropic_beta_tunnel_certificate" "example_beta_tunnel_certificate" {
  tunnel_id          = anthropic_beta_tunnel.example_beta_tunnel.id
  ca_certificate_pem = var.tunnel_ca_pem

  lifecycle {
    create_before_destroy = true
  }
}
```

With this block, Terraform registers the new certificate first and archives the old one afterwards, so the tunnel's only certificate is replaced without a gap. A tunnel can hold two certificates that are not archived, which leaves room for that overlap.